**Tenant Restrictions**

Tenant Restrictions enforce access control at the network level. Administrators use them to restrict which organizations their users can access with credentials that the Claude Code client supplies. They matter alongside server-managed settings, the centrally delivered Claude Code configuration for Teams and Enterprise plans, because those settings aren't delivered to accounts outside the managed organization. The Claude Help Center covers them in "Enforce network-level access control with Tenant Restrictions".